Declaring an incident is reserved for humans in Anthropic's On-Call Kit. When Claude finds something serious, the most it may do toward opening a record is propose that the problem deserves an incident. No incident exists until a person declares it, using the method the team wrote down. That method has to agree with the `incidents` binding in STACK.md, the kit's generated map from capabilities to connected tools. The rule appears under "Incident records" in the ONCALL.md policy template of the anthropics/oncall-kit repository.